**Shift handoff: the CI federation rule**

Notes for the evening engineer. Our `anthropic_federation_rule` for CI is managed with the Anthropic Terraform provider.

**How it is set up.** The rule's own `workspace_id` enables it in staging. One `anthropic_federation_rule_workspace` resource adds the sandbox workspace, since each of those resources enables a rule in one more workspace.

**Finished today.** Until this morning `applies_to_all_workspaces` was `true`. In that mode the rule was enabled everywhere, and creating or destroying `anthropic_federation_rule_workspace` resources, or changing workspaces outside Terraform, only edited the `workspace_ids` list. I set the flag to `false` and set the rule's `workspace_id` in a single apply, as narrowing a rule requires. The rule is now enabled only in the workspaces on `workspace_ids`, and that list can hold more than the one I set.

**Open item 1.** The current plan shows that someone disabled the rule in sandbox. The next `terraform apply` enables it there again, so ask whether the change was deliberate before you apply.

**Open item 2.** Run this before any apply:

```text
terraform plan -refresh-only
```

If anyone enabled the rule in a workspace that we never declared, a plain plan reports no changes for it and Terraform won't undo it. The refresh-only plan shows the extra workspace in `workspace_ids`. An apply writes the new list to state, and later plans stay silent about it.

**Finding the author.** The Compliance API records each of these enable and disable changes along with who made it. Look there for both items.